Priyanka runs observability for a logistics company with a staging gateway and a production gateway, and on her dashboards the usage from both looks identical. She wants every record stamped with the environment it came from.

The Claude apps gateway handles this with `telemetry.resource_attributes` in `gateway.yaml`. The key puts fixed labels on the telemetry of sessions signed in through that gateway. Each label is an OpenTelemetry resource attribute, and all destinations under `forward_to` get an identical set.

```yaml
telemetry:
  forward_to:
    - url: https://otel-collector.internal.example.com
  resource_attributes:
    service.namespace: claude
    deployment.environment.name: prod
```

On the staging gateway she gives `deployment.environment.name` a different value. The labels reach sessions only if `telemetry.forward_to` and `listen.public_url` are configured too, and every gateway replica must run Claude Code v2.1.281 or later.